**Invalid file name: forbidden characters and length**

Invalid file name is the Files API's 400 error for a name that breaks its rules. A name must be 1 to 255 characters long. It may not contain any of these characters: `<`, `>`, `:`, `"`, `|`, `?`, `*`, `\` or `/`. Unicode characters 0 through 31 are also forbidden, a range that includes tab and newline. A name such as `budget_2025.pdf` passes, while `budget|final.pdf` does not.